**Q: Our lab has its own pipelines and an in-house API. Are we stuck with whatever skills Claude Science ships with?**

You aren't limited to the shipped set. Anthropic calls the Claude Science skill catalog "opinionated but open" and describes three ways for a lab to add to it.

A lab can save any working pipeline as a reusable skill. It can build a custom specialist for its own methods, and it can do that from inside any session. It can also wrap an internal API once, after which every future session inherits it. For your lab, the pipelines could become skills and the in-house API would need wrapping a single time.